Anthropic's advisor consult check of September 24, 2026, counted how often Claude Sonnet 5.5 asked a Claude Opus 5.5 advisor for input through the advisor tool, with one attempt on each of 20 SWE-bench Pro problems. At `xhigh` effort, Sonnet 5.5 consulted on 3 of the 20 without the suggested system prompt for coding tasks, and on 4 of the 20 with that prompt. In each case the consultations came on its attempts with the most turns.